Claude subscribers aged 18 or over on Pro, Max, Ultra or Team, even on a trial or a new subscription, can order one free sticker pack each by January 3, 2027, while supplies last. The order goes through a separate company, Brilliant, which collects the address on its own site under its own terms and ships only to places it serves. Employer gift rules are for the recipient to follow. The offer carries no cash value, is void where prohibited, and can be ended by Anthropic at any time. It comes from Claude Code's holiday letter for 2026.